**We fixed our collector hours ago, but `last_error` on our Claude API telemetry destination still shows the old failure. It should reset to null once deliveries succeed, so is something still broken?**

Not necessarily, because it doesn't reset. In a Claude API telemetry destination's `delivery_health.traces`, a later successful delivery does not clear `last_error` or `last_error_at`. Those two fields always change together and keep describing the most recent failed delivery of spans to your OpenTelemetry endpoint.

To see whether you have recovered, compare timestamps. If `last_success_at` is later than `last_error_at`, a delivery has succeeded since that failure. A health check that alerts whenever `last_error` is non-null would keep firing after recovery, so base the check on the two times instead.